**Ground rules for our shared Google Cloud project**

Several teams call Claude from this project through Claude Models on Google Cloud (Anthropic managed). Anthropic runs the API, and Google Cloud handles access and billing.

**Rule 1: Name the feature group in every proposal.** There are four. Messages API features span model capabilities, tools, context management, files and skills. The other three are Claude Managed Agents, Claude Code used with the Google Cloud project, and administration and compliance. The Models API is available alongside the Messages API.

**Rule 2: Ask about anything unlisted.** When a proposal depends on a feature that appears in none of the groups, the question goes to our Anthropic account representative.

**Rule 3: Verify crossover before an agent relies on a Messages API feature.** The Files API works with Claude Managed Agents, and so does the MCP connector, which is beta along with its client-side MCP helpers. Just some features cross over like this, so the proposal cites what the feature's page says under **Availability**.

**Rule 4: Record who created each scheduled deployment.** Scheduled deployments are a beta Managed Agents feature. A scheduled run doesn't test whether the deployment's creator still has access, which means a schedule can outlast its owner's permissions. It stops when someone pauses, updates or archives the deployment.

**Rule 5: Review before closing an access change.** Whoever removes a user or rotates a service account goes through all Managed Agents sessions and deployments created by that identity and decides what happens to each one. Running sessions and scheduled deployments continue after the revocation.